To find out which encryption keys and storage buckets a user profile has for Claude on Google Cloud's Agent Platform, and what status each region is in, a developer sends a GET request to the profile's Google data controls path in the Claude API:

```
GET /v1/user_profiles/{user_profile_id}/providers/google/data_controls
```

Here `{user_profile_id}` stands for the profile being looked up. The Claude API reference calls this endpoint "Get Google-Managed Data Controls" and lists it under Providers in the User Profiles API, which is in beta.